### Doesn't a signed BAA cover every Claude workspace?

*I always understood a BAA to be account-wide. So it would include a workspace with Enterprise Frontier Safeguards on, correct?*

Incorrect. On Claude Platform, Enterprise Frontier Safeguards (EFS) is not a HIPAA-eligible service, and it is not covered under your Business Associate Agreement (BAA) with Anthropic. Having a BAA does not extend to a workspace that uses EFS.

The working rule is that protected health information (PHI) must not be sent to any EFS workspace. Who the data came from makes no difference. A company that offers EFS to its customers and relays their requests is bound by the same rule, so PHI sent on a customer's behalf is barred too. If your customers' traffic includes PHI, plan to split that traffic before you accept the EFS terms.